**Five mistaken beliefs about GitHub Actions federation in the Admin API**

Workload identity federation (WIF) lets a GitHub Actions job exchange its token for access as a service account. The method names below are Python, under `client.beta.organization`.

**"Creating the rule finishes the setup."** A full setup is `service_accounts.create`, `federation.issuers.create`, `federation.rules.create` and `service_accounts.workspaces.add`. The rule references the IDs from the first two calls. The fourth call is dropped only when the rule's workspace is the Default Workspace, which already holds the service account. All four need an `org:admin` OAuth token.

**"`subject_prefix` is the simple way to pin a repository."** GitHub formats the `sub` subject in more than one way. Match claims instead:

```python
match={"audience": "https://api.anthropic.com",
       "claims": {"repository_id": "<repo-id>", "repository_owner_id": "<owner-id>",
                  "ref": "refs/heads/main", "event_name": "push"}}
```

**"With `ref` set to main, `event_name` is redundant."** Outsiders can start some other events on main, so removing `event_name` is unsafe. The claim doesn't replace branch protection either: any job started by a push to main matches, so main must be protected.

**"The audience is purely a server-side setting."** It has a workflow side. With the `match` shown above, the workflow must ask for `https://api.anthropic.com` as its token's audience.

**"`role="developer"` works on every call."** That keyword is for people, on `users.update` and `invites.create`. The federation setup uses two others: `organization_role="developer"` when creating the service account, and `workspace_role="workspace_developer"` when adding it to a workspace. The latter is also what `workspaces.members.add` takes.